**The keystroke that seems to do nothing**

Marisol edits grant proposals and rarely touches her mouse. When Claude Desktop asks permission for an action, she answers from the keyboard. One morning she pressed her usual key, the button took focus, and the request stayed on screen.

This was intended behavior. Claude Desktop v6.6395.0 (2026-11-17) changed approval shortcuts, the keys that answer an approval card, to need a second press when keyboard focus is outside the card. The steps became:

1. Press the shortcut once. Focus moves to the button.
2. After a moment, press the same key again. That confirms the choice.

The second press is tied to where focus sits: it is needed when focus is outside the approval card. Marisol's focus had been in the message box, so her first press only moved her to the button.